A scientist who wants a structured way to learn how to approach research work with AI, and who has about 3 hours to spend, can take a 40-lesson program on Claude Academy. No completion badge is awarded at the end, and the program is labeled beta. Its name is AI Fluency for Scientists.